**`linux/amd64` and `linux/arm64` in MCP tunnel release 3.0.0**

`linux/amd64` and `linux/arm64` are the two platforms for which the images of release 3.0.0 of the Claude Enterprise MCP tunnel stack were published on December 15, 2026. The pair applied to both images in the release: the proxy image `tunnel-gateway` at `v1.0.0` and the tunnel client image `tunnel-client` at `v0.4.9`.